**Finished "AI's impact and your discipline" on Claude Academy. What's next, and is it another solo activity?**

The next lesson in the teaching AI Fluency course involves other people: you work with colleagues. Its focus is on applying your disciplinary knowledge so that the AI Fluency Framework becomes specific to your field. Together with those colleagues, you develop discipline-specific applications of the 4Ds. Where "AI's impact and your discipline" has you analyze AI's effects on your field and articulate your position in a conversation with Claude, the lesson that follows turns to tailoring the framework to the subject you teach.